The `role` claim in a Zoom Meeting SDK signature, the JSON Web Token that authenticates a user joining a meeting, takes one of two values. A value of 0 means Participant, and the user joins as an attendee. A value of 1 means Host, and the user joins as host. According to the Zoom plugin's Meeting SDK authorization reference, the Host role has a condition attached: it requires the host key or being the meeting owner.